A Claude request to Amazon Bedrock (`bedrock-runtime`) can stay within the model's context window and still be too big to send. This is a risk with many images or with large documents, where the size of the request may run out before the token allowance does. The constraint responsible is Bedrock's limit on request payloads, which is set at 20 MB.